**MCP connector: purpose in brief**

The MCP connector connects Claude to remote MCP servers so that Claude can call the tools those servers offer. Its benefit for a Claude Platform developer is that there is no need to run an MCP client of one's own. It fits when the server is remote and the goal is access to that server's tools.